The boolean `disable_parallel_tool_use` belongs inside the `tool_choice` object of a Claude API request, next to `type`. When it is `true`, Claude uses no more than one tool in a response:

```json
{"type": "auto", "disable_parallel_tool_use": true}
```

Any `tool_choice` value can carry the flag. When it is left out, the default applies and Claude may request multiple tool calls in a single response. With type `auto`, as shown above, Claude still decides whether to call a tool, so the flag sets an upper limit only.